# Briefing: Deprecated and Current Zoom Revenue Accelerator Endpoints

**Subject.** The partner-built Zoom plugin for Claude, found in Anthropic's knowledge-work-plugins repository, includes a reference that maps Zoom API endpoints to granular OAuth scopes. Zoom Revenue Accelerator scopes there start with `zra:`.

**Duplicate rows.** Most endpoints in the Accounts and Conversations groups appear twice, once tagged [Deprecated] and once as current, and the scopes usually match. Both versions of "Get indicators settings" show `zra:read:indicator` and `zra:read:indicator:admin`. Adding a conversation, by file ID or download URL or by meeting record URL or meeting UUID, is `zra:write:conversation` in both versions. "Upload IQ file" and "Upload iq multipart file" keep `zra:write:file`, the scope also given for "Initiate and complete a multipart upload".

**The mismatch.** "Add new comments to the conversation" changes scope between versions:

| Version | Listed scopes |
|---|---|
| Deprecated | `zra:write:conversation_comment`, `zra:write:conversation_comment:admin` |
| Current | `zra:read:list_conversation_comments`, `zra:read:list_conversation_comments:admin` |

The scope shown for the current version is the same one listed for reading comments. The other comment operations are consistent across versions, with editing under `zra:update:conversation_comment` and deletion under `zra:delete:conversation_comment`.

**Suffixes.** Accounts and Conversations endpoints come in unsuffixed and `:admin` forms, and none has a `:master` scope. "Get a user's playlist" is the single endpoint that lacks an `:admin` form, listing only `zra:read:list_conversation_playlists`.